**Three startup failure reasons**

The Claude Agent SDK for TypeScript added these startup failure reasons across three releases:

- `sandbox_required_unavailable` (0.3.314) appears in `startup_failure_reason` on the result Claude Code writes when a required sandbox cannot run.
- `initialize_not_first` (0.3.317) marks a `--await-initialize` launch whose first stdin line is not the initialize request.
- `config_file_invalid` (0.3.318) is reported when a configuration file read at startup isn't valid JSON.